For a live sports commentary widget, Claude Sonnet 5.5 is told to answer without reasoning first, using `thinking: {"type": "between_tools"}`. The developer still wants leaner, cheaper replies and wonders whether any control remains. The effort parameter does, since it applies to every output token: text, tool calls and function arguments, and thinking when thinking is active. It therefore works with thinking or without it. In the Python SDK for the Messages API:

```python
client = anthropic.Anthropic()

response = client.messages.create(
    model="claude-sonnet-5-5",
    max_tokens=4096,
    thinking={"type": "between_tools"},
    messages=[{"role": "user", "content": "Describe a last-minute equalizer"}],
    output_config={"effort": "low"},
)
```

Lower effort also means fewer and terser tool calls. On Claude Sonnet 5.5, `between_tools` is accepted at `low`, `medium` and `high` effort, and it returns a 400 error at `xhigh` or `max`.